The login screen of a music production web app is nearly black, and the white "Sign in with Claude" button glares against it. A front-end developer has begun writing his own overrides to darken the background and lighten the text.

Claude Platform OAuth, a beta service, already includes a dark version of its Claude button, and choosing it is one of the two permitted changes to the look, along with size. He adds the `claude-button-dark` class beside `claude-button`, keeping both on the element: `class="claude-button claude-button-dark"`. The second class works by giving new values to four CSS variables that the base class defines:

```css
.claude-button-dark {
  --claude-button-fill: #141413;
  --claude-button-fill-hover: #262624;
  --claude-button-text: #FAF9F5;
  --claude-button-border: #73726C;
}
```

This rule is part of the CSS that Anthropic supplies for the button, so his custom overrides can be deleted.